**Q: Could you list the cloud-platform client classes in Anthropic's C# SDK? I guessed `AnthropicBedrockClient` and want the exact names before I plan our NuGet dependencies.**

There are four platform namespaces in the Anthropic C# SDK, each with its client class:

| Namespace | Client class |
|---|---|
| `Anthropic.Bedrock` | `AnthropicBedrockMantleClient` |
| `Anthropic.Vertex` | `AnthropicVertexClient` |
| `Anthropic.Foundry` | `AnthropicFoundryClient` |
| `Anthropic.Aws` | `AnthropicAwsClient` |

Your guess for Bedrock was missing a word: the class is `AnthropicBedrockMantleClient`. `Anthropic.Aws` is a distinct namespace from `Anthropic.Bedrock` and has its own class, `AnthropicAwsClient`.

For dependency planning, these platform clients are delivered as separate NuGet packages, so a project adds the package for each platform it targets. The general `AnthropicClient` is in the root `Anthropic` namespace.